The cold-start-interview component of Privacy Legal, a plugin on the Claude marketplace, runs an interview that learns the user's privacy practice. It then writes a file named CLAUDE.md from three inputs: the user's policy, the user's Data Processing Agreement (DPA) template and a reference Privacy Impact Assessment (PIA). According to the plugin's listing, it is meant for the first run, or for when CLAUDE.md is missing or has placeholders.